**Q: We're adding Zoom Contact Center chat to our native mobile app. What order should the SDK setup follow before the chat screen is shown?**

The Contact Center runbook in the partner-built Zoom plugin (Anthropic's knowledge-work-plugins repository) gives this as the common native/mobile order:

1. Initialize the SDK context early.
2. Get the service instance.
3. Initialize the service with `ZoomCCItem`.
4. Register the listener/delegate.
5. Call `login()` where it is required, which is typically for chat and ZVA.
6. Call `fetchUI()` to present the channel view.

Since you are building chat, expect step 5 to apply. Note also that the listener or delegate is registered before both `login()` and `fetchUI()`, and that presenting the view comes last.